**Interview practice: self-hosted environments in Claude Managed Agents**

An interviewer hiring for a platform role might probe how the Claude Managed Agents beta API treats self-hosted environments. Model answers follow each prompt.

*"How would you tell whether work is piling up?"*
I would call WorkQueueStats, `GET /v1/environments/{environment_id}/work/stats`. It describes the self-hosted work queue in terms of depth, pending and workers. I would send my API key in `x-api-key`, the authentication this endpoint uses.

*"One claimed work item has to end. What do you send?"*
StopWork. It needs the environment's ID and the work item's ID: `POST /v1/environments/{environment_id}/work/{work_id}/stop`, again with `x-api-key`. From Python or TypeScript, I would use `client.beta.environments.work.stop`.

*"A colleague wants to attach a GitHub repository to a session there. Will that work?"*
No. AddResource, `POST /v1/sessions/{session_id}/resources`, is the endpoint for giving a session a `file` or a `github_repository` resource, but self-hosted environments reject both types.

*"Then which resource can such a session have?"*
Only a `memory_store`. I would also point out the timing: memory stores attach when the session is created, on any kind of environment, so one has to be part of the create request. AddResource cannot supply it to a session that already exists.

*"Any headers beyond the key?"*
Every endpoint needs `anthropic-version`, and these calls also need `anthropic-beta: managed-agents-2026-04-01`. The SDK sets the beta header automatically for `client.beta.environments.*` and `client.beta.sessions.*` calls.